**What the store handles after a Link purchase**

The store is the contact for problems with the order itself when Claude Duet has bought something with Link, Stripe's digital wallet. It handles order status, delivery, cancellations, returns, damaged or incorrect products, and product refunds. Payment and account issues go to Link Support instead, and mistakes in Claude Duet's selections go to Anthropic's Support team. Claude Duet is a research preview for Pro and Max plans in the US.